**Leaving feedback on a passage of a Claude doc by keyboard**

To leave feedback on a passage in Claude Docs without touching the mouse, highlight the passage and open the comment box from the keyboard. Return posts what you typed and puts focus on the new comment, so a line break inside the comment needs Shift+Return instead. Typing @ mentions a person. If you change your mind, Escape throws away the draft and takes you back to the doc's text, where the same words are still selected. The box is labeled "Add a comment," and its shortcut is Cmd+Option+M, or Ctrl+Alt+M on Windows.